The Zoom plugin's Contact Center Android runbook, in Anthropic's knowledge-work-plugins repository, covers cleanup in its fifth step, "Confirm Cleanup + Upgrade Posture". It says to end the channel session and release service resources cleanly. Although the runbook is written for Android, this step also includes a note about the other mobile platform: iOS integrations should forward app lifecycle callbacks.